# Seeing what plugin hooks report in Claude Code telemetry

Hooks inside official-marketplace plugins can have their reports surface in an organization's OpenTelemetry backend, which Claude Code feeds once an exporter is in place. An administrator looking for the same data from a plugin outside the official marketplace, such as one in the organization's own marketplace, will not find it, since emission is limited to official-marketplace hooks. The event to query is `claude_code.hook_plugin_metrics`.